Claude Duet is an Anthropic app where Claude acts as a proactive agent and comes to the user first. Anthropic names three ways in which the user stays in control of that agent: decision cards, standing rules and browser handoff. How these keep the user in control was one of the learning topics of the "Meet Claude Duet" webinar scheduled for Dec 17, 2026.